Sanjay Subramanian, Anthropic Alliance Leader and Principal at PwC US, described PwC's use of Claude for PowerPoint in Anthropic's December 16, 2026 announcement. He said PwC teams use the add-in within the Microsoft 365 tools they already rely on every day to turn complex analysis into clear, compelling stories for clients. PwC's people, he said, focus on "testing the thinking, sharpening the insight and shaping the recommendation." He also stated: "Every deliverable still gets human review before it reaches a client."